**Q: I want to steer the Claude Code session on my laptop from my phone. We're on Claude Enterprise, and since the session runs locally, I figure cloud permissions don't matter. Correct?**

They do matter. The feature you want is Claude Code remote control, a capability in Claude Enterprise custom roles that lets members control Claude Code sessions running on their own computer from claude.ai/code or Claude Mobile. It requires the Claude Code cloud sessions capability, which is the ability to run Claude Code sessions in the cloud.

Even though your session runs on your laptop, remote control won't be usable while cloud sessions is off. If your role is set to "Custom," ask whoever manages roles to confirm that your custom roles grant both capabilities and that the features are enabled at the organization level.